A lawyer who mostly negotiates vendor contracts was handed a legal plugin by a colleague and is unsure whether it suits his work. The short preamble of the `cold-start-interview` skill, which opens setup for the `employment-legal` plugin in the claude-for-legal repository, answers that in its first line. It says the plugin "is for people who handle hiring, terminations, investigations, leave, policies, worker classification, and international expansion." Vendor contracts are not on that list. For users whose area is different, the preamble points to another command:

```
/legal-builder-hub:related-skills-surfacer
```

The skill tells Claude to keep this preamble to 3-4 short lines and to ask whether the user wants the quick or the full setup, so he learns who the plugin is for before the interview starts.